**Secondary endpoints: how many, and how much detail, in the clinical-trial-protocol skill?**

The clinical-trial-protocol skill in Anthropic's anthropics/healthcare repository expects 2-5 secondary endpoints, and it has Claude describe each one individually in Section 8.1 (Efficacy Assessments) of the protocol. Every entry starts with the endpoint name, taken from Section 3 of the protocol. The measurement procedure follows, in detail similar to that given for the primary endpoint. The validated instrument is specified by its name, version and scoring. Timing is stated per the Schedule of Activities, abbreviated SoA. The entry also identifies the assessor, meaning who performs the measurement, and covers quality control.